A graduate student collecting chart questions to train a vision model comes across the benchmark that Anthropic used to test close-up views for Claude. Its questions and correct answers look like ready-made training data.

That benchmark is Chartography, from Surge AI, with 100 chart-reading questions. It was used to evaluate the Claude Cookbook zoom tool, which crops and magnifies image regions, on claude-fable-5 and claude-sonnet-5. Chartography is a held-out evaluation set and must not be used for training, and its dataset card ships a canary string for exactly that purpose.

Rights are split. The prompts, golden answers and metadata are © Surge AI under CC BY 4.0. Chart images sourced from the web remain the property of their original rights holders. The Claude Cookbook redistributes nothing from the dataset and generates its own demonstration chart. The student can evaluate on Chartography but needs training data from elsewhere.